The Claude Messages API accepts a `POST` request at `https://api.anthropic.com/v1/messages`. A cURL call authenticated with an API key sends three headers: `content-type`, `x-api-key` and `anthropic-version: 2026-10-21`. The JSON body names the model, sets `max_tokens` and lists the `messages`.

```bash
curl https://api.anthropic.com/v1/messages \
  -H "content-type: application/json" \
  -H "x-api-key: $ANTHROPIC_API_KEY" \
  -H "anthropic-version: 2026-10-21" \
  -d '{
    "model": "claude-opus-5-6",
    "max_tokens": 1000,
    "messages": [
      {
        "role": "user",
        "content": "What should I search for to find the latest developments in renewable energy?"
      }
    ]
  }'
```